While working through an MCP-served skill's supporting files, an agent may come across a second `SKILL.md` in a subdirectory. Reading it is no different from reading any reference file in the outer skill: the content is plain markdown, and the host is forbidden from acting on the YAML frontmatter found there. The folder around that file is likewise just supporting material as far as the outer skill is concerned. SEP-2640 (MCP Skills Extension, created 2026-04-23) sets this rule for nested skills, summarizing it as "nested content is supporting content."